Connectors on a Claude apps gateway needed a one-time reconnection for some people after the Claude Desktop v5.11492.0 update (2026-11-12), a change reported for third-party (3P) deployments. This could happen on a computer login that several people share, or on a login that had used another sign-in method before the gateway.